**Q:** What's different about the `archil/` demo in claude-quickstarts, and what extra setup does it need?

**A:** On the host, `archil/` works like the Docker demos under `managed-agents/self-hosted-sandboxes/`: a poller claims Managed Agents sessions from the self-hosted environment's queue, using `on-work.py` instead of `on-work.sh`. The difference is where sessions run. Each one goes into an Archil persistent sandbox with a shared EDGAR disk instead of a local container.

Setup adds three things, covered in the demo's README: extra Archil credentials, a dependency install, and a one-time data load.

```
pip install -r requirements.txt
python seed.py
```

To create sessions, the demo wraps the `ant beta:sessions create` command in `./fanout.sh`.